The `/sr` command in Accessfy Accessibility Checker – WCAG 2.2, a Claude marketplace plugin, shows how a screen reader moves through a page, using Accessfy. Its listing names four things that the command covers: announcements, Tab order, keyboard traps and unnamed fields. It is one of the plugin's five slash commands.

```
/sr
```